**Is there anything in the Claude marketplace for Morningstar investment information, and where do I find it?**

Yes. The Claude marketplace lists a connector called Morningstar, and its page is at claude.com/marketplace/plugins/morningstar-connector. Under the name, the listing carries the tagline "Up-to-date investment and market insights." The page has an "Add to Claude" link, which opens in a new tab, for anyone who wants to add the Morningstar connector to Claude. The same page also gives a short description of the connector and lists the names of the six tools that it provides.